A team that calls Claude through Amazon Bedrock's `InvokeModel` API, on the `bedrock-runtime` endpoint, adds the `aws-sdk-bedrockruntime` gem to its Ruby project and uses `Anthropic::BedrockClient`. Another team, working against the `bedrock-mantle` endpoint, depends on the `aws-sdk-core` gem instead and uses `Anthropic::BedrockMantleClient`. Both classes come from the Anthropic Ruby SDK's support for Bedrock.